# How to prepare Claude Code managed settings for version 2.1.341

These steps are for administrators who control Claude Code through managed settings, including those who run Claude Desktop. They cover changes released in Claude Code 2.1.341 on December 9, 2026.

1. **Find sandboxed commands that depend on saved logins.** The release stopped sandboxed commands from reading saved SSH, cloud and similar logins by default. A single login can be allowed with `sandbox.filesystem.allowRead`. Setting `sandbox.credentials.preset` to `"none"` allows all of them.

2. **Work out whether Claude Desktop is affected.** In 2.1.341 the hiding of saved logins was paused in Desktop, with two exceptions where it did apply: when telemetry is off, and on third-party providers where Claude Code's own settings turn on the sandbox.

3. **Keep access in Desktop if people need it.** The release told Desktop admins to set `sandbox.credentials.preset` to `"none"` in managed settings. It came with a warning: without `parentSettingsBehavior: "merge"`, any setting placed there turns the sandbox off. Check for that value before adding the preset.

4. **Expect an auto mode policy to reach open sessions.** After 2.1.341, turning auto mode off for the organization also applied to sessions that were already running, soon after they next entered auto mode.

5. **Read the gateway's startup warnings.** When a `desktop` setting named an option that Claude Desktop had removed, the gateway used to refuse to start. Version 2.1.341 changed it to start and show a warning, so a successful start no longer shows that every `desktop` setting is current.